**How long Claude Code sessions continue near the context limit**

A long working session accumulates conversation and moves toward a full context window. In Claude Code the user isn't expected to watch for that point or step in, because the conversation gets compacted ahead of it, while there is still room left in the window. This default is automatic compaction, and it is what keeps an extended session running.